**Why am I being asked for a list of CA fingerprints during a tunnel incident?**

*I run the stack for our Claude Enterprise MCP tunnel. Our Owner pinged me: "send me the CAs." What is she going to do with them?*

She's running the tunnel check from the compromise response, which hunts for certificates and tokens that nobody can account for. It takes two people. You, the engineer, write down every certificate authority (CA) that should be on the tunnel, identified by fingerprint, and hand over the list. The Owner (Owner or Primary Owner role) then compares it with the **Certificates** section of the tunnel's page. She also checks each token on the tunnel. Your list is the baseline that lets her spot a certificate that doesn't belong.